Claude Sheets is listed in the Claude changelog under the Artifacts feature of the Claude product. It works from a request in any chat: a user asks Claude for a tracker, a budget or a financial model, and Claude builds a working spreadsheet that has tabs and formulas. Editing continues after the first version, because the user, their team and Claude can all keep changing the sheet together.